The value of `include_inherited`, an optional query parameter on the workspace list endpoint of Claude Platform's Rate Limits API, determines how to interpret a group that is absent. At its default of `false`, the response lists only overrides (limits stored on the workspace), so an absent group has none and inherits the organization-level limit. At `true`, absence has two possible causes: the group doesn't apply to the workspace, or the organization has no limit set for it.